**Q: My Claude Code skill builds a summary and then publishes it as an artifact. How do I write an eval grader that checks the published artifact?**

You can't grade that step. The Artifact tool is turned off in `claude plugin eval` runs, so the agent under test has no way to publish an artifact there. A skill that ends by publishing one can be graded only on what it produces before that point. Aim your graders, the pass/fail checks attached to each case, at the earlier work. For your skill, that could be a regex over the reply, a check that a particular tool was called, or a rubric that a second model judges the reply against.